Idle time raises two separate questions for self-hosted Claude Managed Agents on Docker Compose. One is how long the session's volume of files is kept while the session sits idle. The answer is a value in days or hours, such as `30d` or `12h`, given to `CMA_SANDBOX_WORKSPACE_KEEP` in `.env`. The other is how long the sandbox itself stays up after a turn, which is 1 minute by default and is changed in the same file with `CMA_SANDBOX_MAX_IDLE`.